An owner who has connected two accounting ledgers and wants overdue invoices chased will be asked which ledger holds the invoices, and the chosen one will be named. With a single ledger connected, that ledger simply supplies the accounts-receivable data, because no ledger ranks above another. These rules come from invoice-chase, a skill in Anthropic's Small Business plugin in the anthropics/knowledge-work-plugins repository on GitHub. Eight systems can feed it: Airwallex, MYOB, NetSuite, PayPal, QuickBooks, Stripe, Xero and Zoho Books.